**Token usage jumps whenever my analytics Agent Skill fires, even for a one-line question about sales numbers. All four departments' table schemas sit in one file. How do I cut that down?**

Split the material by subject area. This is the "domain-specific organization" pattern for Agent Skills that span multiple domains: each domain gets its own reference file, and `SKILL.md`, the Skill's main instruction file, points to them. Claude can then skip content that has no bearing on the request. When someone asks about sales metrics, it needs only the sales-related schemas, and the finance and marketing data stay unread. You gain two things from the split: token usage stays low, and the context that Claude works with stays focused on the question.